**Q: I want one shared token cap in our preprocessing step for Voyage AI text, multimodal and reranker calls. Is there a single safe number?**

A 32,000-token context length applies across those three families, with one exception. The legal text embedding model `voyage-law-2` is limited to 16,000 tokens, so give it a lower cap of its own.

Everything else in those groups, such as `voyage-4`, `voyage-finance-2`, `voyage-multimodal-3.5`, and `rerank-3`, has 32,000. The contextualized chunk models `voyage-context-4` and `voyage-context-3` follow a separate rule: 120,000 tokens when `enable_auto_chunking` is `true`, and otherwise 32,000 in total across all inputs. These are Voyage AI by MongoDB models; Anthropic does not offer an embedding model.